# Design note: organization settings that decide whether Remote Control works

This note is for people who configure Claude Code across an Enterprise organization and want developers to use Remote Control, the feature that connects claude.ai/code and the Claude mobile app to sessions on developers' own machines.

## Provider and sign-in route

Some deployments exclude the feature. Developers who use Claude Code through Amazon Bedrock, Google Cloud's Agent Platform or Microsoft Foundry cannot use Remote Control, and neither can those who sign in through an enterprise Claude apps gateway.

## Role design

Where custom roles govern access, grant two permissions: cloud sessions and **Claude Code remote control**. One without the other is not enough. An affected developer who runs `/remote-control` sees `Remote Control is disabled by your organization's policy`. An Owner corrects this under Organization settings > Roles.

## Environment variables

Four variables turn off feature-flag evaluation, and they fall into two groups.

| Variable set | Effect on Remote Control |
| - | - |
| `CLAUDE_CODE_DISABLE_NONESSENTIAL_TRAFFIC` or `CLAUDE_CODE_DISABLE_FEATURE_FLAGS` | Unavailable |
| Only `DISABLE_TELEMETRY` or `DO_NOT_TRACK` | Available, unless the organization requires Trusted Devices |

A variable in the first group must be unset wherever it is defined, whether in the shell environment or in a `settings.json` file's `env` block.

The second group carries two conditions. An organization that requires Trusted Devices must have the variable unset before Remote Control can be used. Elsewhere the variable can stay, provided the version is recent enough: Claude Code v2.1.283 or later, or v2.1.304 or later in the Claude Desktop app.